The ngrok-engine skill in the Ngrok Agent Skills plugin for Claude is a reference for ngrok's traffic model. It explains what an endpoint is and what happens to traffic at the edge. Its coverage includes three endpoint types (agent, cloud and internal), along with bindings and protocols, where the Claude marketplace listing names HTTP, TLS and TCP.